A design agency tried a project-tracking connector in Claude last spring and later removed it. Now several designers have asked for it again, and Tomás, the agency's administrator, finds that his approval script fails for this one tool.

He is calling the Admin API's Approve Connector Request endpoint (`POST /v1/organizations/connector_requests/{directory_connector_id}/approve`). A Connector Request gathers members' requests for one directory connector. The response is HTTP 400 with `connector_previously_removed` in `error.details.error_code`, which means the organization enabled this connector earlier and has since removed it.

Only an owner in claude.ai can enable such a connector again. Tomás asks an owner to do that, and enabling it there also approves the Connector Request. The endpoint belongs to the beta Connectors API (header `anthropic-beta: ce-connectors-2026-09-16`), which is for Claude Enterprise organizations only and excludes organizations with HIPAA readiness enabled.